Claude Platform on AWS puts Anthropic in the position of an independent data processor for inference data. Amazon Bedrock works another way: AWS is the data processor there, Anthropic retains neither inference inputs nor outputs, and Anthropic's Zero Data Retention (ZDR) program doesn't apply. One rule spans the two offerings. Covered Models, a group that includes Claude Opus 5.6, carry a data retention requirement on Bedrock and on Claude Platform on AWS alike.